`earlierNames: true` is a setting in the Kubernetes server values file of self-hosted Claude Managed Agents. It concerns deployments first installed on 0.15.0 or earlier, which use the name `cma-onprem` where later releases use `cma-server`. With the setting on, your objects keep their earlier names through every upgrade. The `cma-server` namespace and the `cma-server-image` image are unaffected by it.